Async calls are defined by a single test on the Messages API: the call's first result, meaning the `tool_result` block in the `user` message right after the call, has `status: "running"`. From then on the call counts as running, and it keeps that state until its final result, a block without that status, is in `messages`. Only a call to a custom tool that the request defines can be async, and the model has to be Claude Opus 4.8 or newer. The API reads this state from the conversation alone.